A music teacher updating his professional portfolio plans to take a screenshot of his quiz result to show that he finished an AI course. Claude Academy gives him something better for AI Fluency for pK–12 Educators. Once he passes the course's final Course Quiz, which requires a score of 80% or higher, a completion badge is added to his account. From his account he can view the badge and share a verifiable link to it, which he can place in the portfolio instead of a screenshot. The badge is added once the quiz is passed, so taking and passing the 8-question quiz is the step that earns it.